Searching for `compaction_control` is part of the inventory for moving the `anthropic` Python SDK from 0.x to 1.x:

```
rg -n -F "compaction_control"
```

The name indicates client-side tool-runner compaction, that is, compaction handled by the SDK's tool runner in the client. Each match goes on the upgrade checklist and is reviewed before the project is considered ready for 1.x.